**Helping Claude recover from a failed tool call**

A failed call to a Python tool function doesn't have to end the task for Claude on Google Cloud's Vertex AI. The exact text of the error is visible to Claude, which creates a feedback loop: Claude can adjust its approach and may try again with corrected parameters. If a call went out with no location and the function reported "Location cannot be empty", the next attempt might include a proper location. The developer supports this recovery by following the guideline "provide meaningful error messages".